Before a Claude API application is pointed at a different model, its thinking configuration needs a compatibility check. One value works on a restricted set of models: Claude 4.6 and earlier, plus Claude Mythos Preview. That value is `"enabled"` in the `thinking.type` field, and it turns on extended thinking. A model outside that set does not accept it, so code that was written for Claude 4.6 with `thinking.type: "enabled"` cannot assume the same setting carries over to a later model other than Claude Mythos Preview.